Work already in flight in a Claude Managed Agents (beta) session with async tools usually survives when the spending limit is hit. Scripts and calls that are open may carry on and keep raising the list cost until they finish, and allowing a call at that point still runs it. Only new calls are blocked. A thread running nothing but MCP Tasks, the long-running MCP calls, loses them: they're canceled, their scripts end, and those scripts' open calls close, including any awaiting the developer. These are rules of the session budget cap.